# Briefing: safeguards on the Legal Builder Hub `/uninstall` command

**Subject.** Anthropic's claude-for-legal repository includes the Legal Builder Hub plugin, which installs community legal skills. Its `uninstall` skill deletes files, and it gives Claude four safety rules to follow. Two of them limit which skills can be removed, one applies before deletion, and one concerns the record of what was done.

**Limits on scope.** The command covers only community skills that were installed through the hub. It never covers a skill belonging to a first-party plugin, meaning one of the 12 core plugins that ship with claude-for-legal. The rule's wording is that these plugins "are off-limits from this command." When the skill a user names resolves to a path inside one of them, Claude's instruction is to refuse.

**Consent before deletion.** The user must confirm before files are removed. Claude is told to show every path that will be deleted. The condition for continuing is stated narrowly: "Proceed only on explicit `yes`."

**Audit trail.** Each uninstall is to be logged. Claude appends to the hub's `install-log.yaml` file, recording `uninstall` as the action together with a timestamp. The stated purpose is to keep the audit trail intact.

**Summary of the four rules.**

- The skill must be a community skill installed through the hub.
- A skill from a first-party plugin is never uninstalled.
- The user sees all paths and confirms before files are removed.
- The uninstall is written to the log.